**Data-handling settings and attestation comments**

Data-handling settings prevent some organizations from saving comments on attestations on claude.ai's Security posture page. A comment that was saved before those settings applied is still stored with its attestation, but the page hides it. No one in the organization can read it on the page, in the report downloaded from the page, or through the Compliance API.